**Getting a credential for Anthropic's federation endpoints**

Before calling the federation issuer or federation rule endpoints of Anthropic's beta Organization API, a caller needs a token, and there are two routes to one. Running `ant auth login --scope org:admin` provides it, and so does a workload identity federation rule (workload identity federation is abbreviated WIF). Either route yields what those endpoints demand: an OAuth access token with the `org:admin` scope.